Trying to verify items in real time while flagging them became a standing instruction for all future reviews in Anthropic's marketing legal review Slack channel. The change followed a newsletter review in which Claude Tag cleared one of its own flags unprompted. Anthropic's August 28, 2026 post described the update as allowing Claude Tag to improve with channel feedback in real time. Claude Tag added the instruction when tagged as @Claude and asked to make that behavior the default by product counsel Molly Villagra.